A translation agency's developer notices that his Model Context Protocol (MCP) server delivers the finished document and then, a moment later, emits a final "all done" status update from a leftover timer. He wonders whether that trailing message is acceptable.

It is not. In MCP specification version 2026-07-28, the progress flow has three stages. First, the client sends a method request containing a `progressToken`, the identifier that asks for updates. Next, while the operation runs, the server sends `notifications/progress` messages that carry that token, for instance 0.2, 0.6 and 1.0 out of 1.0. Finally, the operation completes and the server sends the method response. Progress notifications MUST stop after completion. To fix his server, he sends any last update, such as 1.0 of 1.0, before the method response and cancels the timer when the translation finishes.